**Removing the directory path from Claude Code's startup logo**

The logo that Claude Code shows at startup includes the working directory, and that path can reveal your OS username to anyone watching a screenshare or recording. Giving the environment variable `CLAUDE_CODE_HIDE_CWD` the value `1` takes the directory out of the logo. Under the `env` key of a `settings.json` file, it applies every time `claude` runs.

```json
{
  "env": {
    "CLAUDE_CODE_HIDE_CWD": "1"
  }
}
```